**No refresh code needed for an OAuth-protected MCP server**

Writing a routine to renew OAuth tokens for an agent's MCP (Model Context Protocol) server is unnecessary in Claude Managed Agents when the right credential type is chosen. The vault, where Anthropic manages credentials for you, can renew tokens on its own with the standard OAuth 2.0 `refresh_token` grant. A vault has two MCP credential types, and this automatic refresh belongs to `mcp_oauth`, not to `static_bearer`.